**Same CA, new certificate: renewing without a CronJob**

Keep the certificate authority and replace only the server certificate when renewing a manually provisioned MCP tunnel on Kubernetes (Claude Platform, research preview, Anthropic Helm chart). Do not create a new CA. Inside the install-time `mcp-tunnel/` directory, request, sign for 90 days, and apply:

```bash
export TUNNEL_DOMAIN=YOUR_TUNNEL_DOMAIN_HERE
openssl req -new -key data/tls.key -out /tmp/server.csr \
  -subj "/CN=${TUNNEL_DOMAIN}"
openssl x509 -req -in /tmp/server.csr \
  -CA data/ca.crt -CAkey data/ca.key -CAcreateserial \
  -out data/tls.crt -days 90 -extfile data/tls.ext

kubectl -n mcp-tunnel create secret generic mcp-tunnel-cert \
  --from-file=tls.crt=data/tls.crt --from-file=tls.key=data/tls.key \
  --dry-run=client -o yaml | kubectl apply -f -
```

The signing step reads `data/ca.crt` and `data/ca.key`, and the result lands in the Secret named `mcp-tunnel-cert`.